`CLAUDE_CODE_USE_BEDROCK` is the variable to set when you run Claude Code on Amazon Bedrock with Claude models from the Bedrock model catalog. The Mantle endpoint, selected with `CLAUDE_CODE_USE_MANTLE`, has the same Claude Code feature availability as Amazon Bedrock. `CLAUDE_CODE_USE_ANTHROPIC_AWS` belongs to a separate provider, Claude Platform on AWS, where Claude was bought through AWS Marketplace but calls go to the Anthropic API.